Dmitri's Claude Code mod, an add-on whose hooks run in a session, checks six microservices and pops up one notice per service the moment the check ends. He uses fullscreen rendering and sees only some of the six.

Each notice is a toast from `$.ui.toast`, and in fullscreen rendering Claude Code draws at most three toasts at a time. A toast can therefore run out of time before it is ever drawn.

To confirm, Dmitri starts a session with `claude --debug` and reads the debug log. Besides the line recording each call, a toast lost this way has another line that ends with:

```text
left the stack, never drawn
```

When a mod raises several messages at once, the fix is to put them in one toast, so he combines the six results into a single `$.ui.toast` call.